The social-editorial-experiment skill is included in Social Posts Skills - Automations.app, a plugin in the Claude marketplace. It designs a practical organic social content experiment. The plugin's listing gives that design three parts: one controllable editorial variable, an outcome contract, and honest interpretation limits. It is one of the plugin's 15 platform-neutral Agent Skills.